A toy manufacturer would like Claude Opus 5.6 to write assembly instructions, but it has learned that its Legacy ZDR arrangement doesn't cover the model. (Legacy ZDR is any zero data retention arrangement other than Enterprise Frontier Safeguards ZDR.) The developer wonders whether the model is out of reach.

There is a route on the Claude API: enable 30-day retention for a workspace and call `claude-opus-5-6` from that workspace. This meets the model's 30-day data retention requirement.

The catch is scope. The setting covers the whole workspace, not one model or one job. Before enabling it, the developer should check what else runs there. Any workload that needs Legacy ZDR has to be kept in another workspace, on a model that doesn't require retention.